**Reference sheet: the tools in the Vylo listing for Claude**

Vylo appears in the Claude marketplace with the tagline "Your meeting memory". Its listing describes a product that records the user's meetings and produces notes in clean English, with coverage across 18+ Indian languages. The listing provides eight tools, whose names fall into two groups by prefix.

| Prefix | Count | Tool names |
|---|---|---|
| `get_` | 3 | `get_call_summaries`, `get_capabilities`, `get_transcript` |
| `list_` | 5 | `list_calls`, `list_commitments`, `list_folders`, `list_team`, `list_people` |

**Naming details.** All eight names are lowercase, with words joined by underscores. `get_transcript` is singular, while `get_call_summaries` and `get_capabilities` are plural. `list_team` and `list_people` are two separate tools. Although Vylo's description speaks of meetings, two of the tool names use the word "call": `get_call_summaries` and `list_calls`.

**Access level.** The Vylo listing labels the connection to Claude read-only. It states that Claude is able to see the user's meetings, summaries and transcripts, and that Claude can change nothing. The tool names are consistent with that statement, because every one of the eight begins with `get_` or `list_`, and no name in the set begins with a verb for creating, editing or deleting.